Payment stays with the person, not with Claude, when this transcription plugin is in use. If the connection runs on API credits, what Claude can do is pass along a checkout link, and the user then pays on that page personally. The rule that Claude never pays for anything is stated in the Claude marketplace listing for Scriptivox.